A developer who wants a Sonnet model behind an agent in Claude Managed Agents (beta) has four choices: `claude-sonnet-4-6`, `claude-sonnet-5`, `claude-sonnet-5-5` and `claude-sonnet-5-6`. For an Opus model, the 4.x options are `claude-opus-4-5-20251101`, `claude-opus-4-6`, `claude-opus-4-7` and `claude-opus-4-8`, and the 5.x options are `claude-opus-5`, `claude-opus-5-5` and `claude-opus-5-6`.